The zoom-tool loop in the Claude Cookbook starts with one user message that carries both the question and the image to Claude (claude-fable-5 in the notebook). Claude sees the image in 28-by-28-pixel patches. When a detail is too small, it calls the zoom tool with pixel coordinates, and the developer's code returns a magnified crop of that region from the full-resolution original. This exchange of call and crop repeats until Claude gives its answer.